The owner of an online bicycle shop worries that a chat assistant might put a price it made up on a product card. He asks his developer who actually writes the numbers customers see.

In the presentation contract of anthropics/commerce-agents, described by the commerce-ui-tools skill, the server writes them. A UI component is a tool the model calls. The model's arguments carry only its judgment: which ids to show, in what order, the reason or note for each, and what to compare on. Every fact on the card, whether a title, price, image, metric value or change record, is joined by the server from records that tools returned in the same session. The result is that the frontend never renders a model-authored value. The model can pick and rank three bikes, but their prices come from the tool results.